Diego is adding file editing to a Python support bot for a web agency, running on a Claude 4 model. Requests for different file operations all show up under one name, and he needs a clean way to send each to the right function.

That is how Claude's Text Editor Tool works with version `text_editor_20250728`, for Claude 4 and later models. The handler checks the tool name, reads the `command` field from the input, and dispatches on it:

```python
def run_tool(tool_name, tool_input):
    if tool_name == "str_replace_based_edit_tool":
        command = tool_input.get("command", "")
        if command == "view":
            path = tool_input.get("path", "")
            return text_editor_tool.view(path)
        elif command == "str_replace":
            path = tool_input.get("path", "")
            old_str = tool_input.get("old_str", "")
            new_str = tool_input.get("new_str", "")
            return text_editor_tool.str_replace(path, old_str, new_str)
        # ... handle other commands
```

Here `text_editor_tool` is the object on Diego's side that performs the file operations. He still has to add branches for `create` and `insert`.